A bakery owner named Luis wants hoodies for his staff to wear at a street festival. He has a logo on his website but can't picture how it would look on clothing, and he wants to see costs before committing.

According to its Claude marketplace listing, the Merch Maker plugin starts from a plain request like his: shirts for a team, hoodies for an event, or a gift with a logo. It suggests products, reads the brand either from the user's website or from a logo the user uploads, and prepares design options on real products. Each option comes with a price. Luis can point Merch Maker at his bakery's site or upload the logo file, then compare the priced hoodie designs it returns.